**Trading tokens and time for better-looking output**

About 15–40 percent more output tokens and a considerably longer wait: that is what a more refined visual result cost on Claude Opus 5.6 in Anthropic's testing. In return, most visuals got better, especially graphics and illustrations. The extra effort has to be asked for, since Claude Opus 5.6 keeps visual tasks such as 3D scenes, webpages and artifacts simple by default. A developer who wants the polish adds one short prompt to the `user` message that asks for the piece:

```text
Make visuals look better.
```